Two platforms need no extra dependencies for this sandbox: macOS, where `sandbox-exec` runs with custom profiles, and Windows, where a bundled `srt-win.exe` helper does the work and support is still alpha. Linux containerization comes from `bubblewrap`, also called bwrap. These are the per-platform backends of Anthropic Sandbox Runtime, the `srt` tool for restricting a process's filesystem and network access.